A product team behind an engineering design assistant is scheduling its 2027 work and plans to offer business customers Claude Opus 5.6 with zero data retention (ZDR). The developer needs to know which moment counts when deciding whether a customer qualifies.

Claude Platform sets a dated rule for this model. For Claude Opus 5.6, an end customer must be eligible when you first serve them with ZDR on or after February 1, 2027. Eligible means that the customer has a direct agreement with you and meets Anthropic's eligibility criteria, which you can check by matching them against Anthropic's eligibility list on your own systems.

This qualifies the general rule, under which a customer who was eligible when first served with ZDR stays eligible after leaving the list unless Anthropic says otherwise. The team's schedule should account for each customer's status at that first ZDR service from February 1, 2027.